**I assumed Office usage gets lumped into one number. Can I separate Excel from Word?**

Office usage is already separated by app. Rows returned by the Claude API's List User Activity endpoint (`GET /v1/organizations/analytics/users`, Claude Enterprise plan, API key with `read:analytics`) include `office_metrics`, which contains four objects: `excel`, `outlook`, `powerpoint` and `word`. All four carry the same six fields, shown here for Excel:

```json
"excel": {
  "connectors_used_count": 0,
  "distinct_connectors_used_count": 0,
  "distinct_session_count": 0,
  "distinct_skills_used_count": 0,
  "message_count": 0,
  "skills_used_count": 0
}
```

To compare the two apps for one user, read `office_metrics.excel.message_count` next to `office_metrics.word.message_count`. Since the shape is identical, one parsing function can handle every app.